Earlier messages, `system` and `tools` are the three parts of a Claude API request to follow from call to call when prompt caching seems broken or history may be getting altered. An edit, a trim or a reorder of any of them is worth locating in the loop's code, and the same read-through should confirm whether a cache breakpoint is set. A loop that leaves all three untouched is a legitimate finding and gets reported as one. This inspection is the first step `/claude-api latency-optimize` takes for such reports.